**Worked example: tracing a variance to a tool-change default**

The quote-build skill in the Claude for Manufacturing plugin often has more than one estimate of an operation's hours. The highest-ranked estimate, or rung, is the basis, and the others are cross-checks. Whenever two or more rungs exist, the skill computes the gap in code, once for setup and once for run, and places each result in the figures block:

```
variance = (other − basis) ÷ basis
```

*Step 1: test against the threshold.* A variance is flagged when it exceeds the `Variance flag threshold` in the Plant context, the block that holds the plant's own settings. A plant that has set none gets 15%, labelled "default threshold, not plant-set".

*Step 2: name the drivers.* A flag must say what differs between the two numbers. Examples include a tool-change allowance, a feed taken at nominal diameter, a finish pass present in only one source, a revision change, or a backflushed standard.

*Step 3: check assumed values.* The skill's own illustration uses a tool change of 0.5 min across fourteen tool changes, which comes to seven minutes a piece. If the measured value is 0.15 min, fourteen changes take 2.1 minutes, so the assumption adds 4.9 minutes. In that illustration it is most of a 36% gap.

Tool changes enter geometry-derived hours through the plant's own value. On the CAM path, the skill adds `Tool change min` × the op's tool-change count itself, because it reports that Fusion's `getMachiningTime` ignores the tool-change time passed to it.

When an assumed plant value explains more of a gap than the threshold, it is listed as a driver with its `Basis: assumed` tag. The estimator then sees that the plant's default, and not the cutting, produced the variance.